**Q: I assumed that passing `period = []` to `anthropic_effective_spend_limits` is the same as leaving `period` out. Is that right?**

No, the two give opposite results. In the Anthropic Terraform provider's `anthropic_effective_spend_limits` data source, the optional `period` argument restricts the report to the limit periods you list. An empty list matches nothing. Omitting the argument returns one row for each period for which a member resolves a spend limit. To get everything, drop the argument, and to get a subset, name the periods:

```hcl
data "anthropic_effective_spend_limits" "monthly" {
  period = ["monthly"]
}
```

This matters if `period` comes from a variable that can end up as an empty list.